**New task** is the Cowork option to select after an Inference hooks denial when the denied content sits in a file or in an earlier message. Inference hooks are the Claude Enterprise feature that lets an organization's AI security server allow or deny prompts. If the denied message is the user's latest one, editing it is the route instead, although the edit resends attached files. **Restart from here** resends the whole message unchanged.